# Design note: isolating problems on an organization-managed Claude Code install

Neither of Claude Code's two isolation techniques removes everything that an organization manages, so results on a managed machine need careful reading.

**Under `claude --safe-mode`.** This flag disables your customizations, and it treats managed configuration item by item.

| Managed item | State in safe mode |
| :- | :- |
| Policy in managed settings | On |
| Status line and file-suggestion commands from managed settings | On |
| Command, HTTP, prompt, and agent hooks from managed settings | On |
| Command, HTTP, prompt, and agent hooks in force-enabled plugins | On in v2.1.326 or later |
| The organization's mods | On in v2.1.326 or later |
| Managed skills, `CLAUDE.md` files, and MCP servers | Off |
| Skills, agents, commands, and MCP servers in force-enabled plugins | Off |

If a symptom clears in safe mode, the candidates include the two "Off" rows as well as your personal customizations. If it stays, the "On" rows have not been ruled out.

**Under a clean configuration.** The second technique is for problems that outlast safe mode, or for cases where the settings are in doubt. From an empty directory, you set `CLAUDE_CONFIG_DIR` to a fresh directory in place of `~/.claude` and add `--setting-sources user`, which excludes project files such as `CLAUDE.md`, `.mcp.json`, and `.claude/settings.json`. Managed settings apply in this session as well, and connectors load when you sign in with a claude.ai account.

**Reading a persistent problem.** When the symptom follows you into the clean session, its cause is somewhere other than your user and project configuration. Run `/status` inside that session to see whether managed settings are in effect, and inspect your shell for environment variables.